**Can a developer accept the EFS terms, and on which page?**

*I'm an engineer on the team, not an admin. I'd like to get the Enterprise Frontier Safeguards terms accepted for our Google Cloud (Anthropic managed) setup. Can I do that myself?*

Pass this one to an admin, because accepting the Enterprise Frontier Safeguards (EFS) terms is an admin task on both Claude Models on Google Cloud (Anthropic managed) and Claude Platform on AWS. The admin goes to the Grants or Programs page in the Claude Console, at https://platform.claude.com/settings/grants, and clicks **Open Verification Portal**. The terms are accepted in that portal by following the instructions for your platform. Afterward, your company asks its Anthropic account team for the rest of the setup and waits for the team's confirmation before starting it.